Valuing a company against its peers with trading multiples is done in Claude for Financial Services by typing `/comps`, which belongs to the comps-analysis skill. A discounted cash flow valuation that includes WACC and sensitivity analysis comes from `/dcf`, the command for dcf-model. For a leveraged buyout model the command is `/lbo` and the skill is lbo-model, and filling in a 3-statement financial model template uses `/3-statement-model`, named after its skill. All four are part of financial-analysis, the core plugin in Anthropic's anthropics/financial-services repository.